Pointing a Terraform-managed memory at a different memory store is not an in-place update: the existing resource gets destroyed and then re-created. The reason is that the store's ID, which has the form `memstore_...`, is an argument whose change forces replacement. In the Anthropic Terraform provider that argument is `memory_store_id`, and it is required on every `anthropic_beta_bedrock_memory` resource.